The scope setting of the built-in Microsoft 365 connector is how an admin chooses which of the Dec 10, 2026 additions users can use in Claude Desktop on third-party (3P). Those additions are SharePoint lists and HTML pages, OneNote, sharing links, and finding a coworker's contact details in people search. Claude Desktop on third-party (3P) sends model inference through a provider that the organization configures.